A product manager keeps postponing a cleanup that her engineers badly want, because it would cost months of a specialist's time. She asks whether such a project ever gets done. At Wiz, a cloud security platform, one did, according to Anthropic's customer story. Liron Levin, a software engineer on Wiz's Data Security Posture Management (DSPM) team, said he had wanted to fix a PDF parsing discrepancy, in which different tools gave different results for the same file, for two years. By his estimate, porting 50,000 lines of the 20-year-old Python library pypdf to Go by hand would have taken two to three months of a highly specialized engineer's time. "No product manager would ever prioritize that," he said. The project stayed on the backlog until Levin tried it with Claude Code, which completed the migration in roughly 20 hours.